**Q: I keep hearing we need "champions" for Claude Cowork. Who are they, and how many?**

Champions are enthusiastic adopters inside your organization who help drive peer adoption of Claude Cowork across their teams. Anthropic's guidance for enterprise administrators is to select 2–3 champions per department or team and include them in the pilot group, so they are equipped early and can support colleagues from day one.

To find them, look for two kinds of people: those already experimenting with AI tools, and those who volunteered for the pilot. Once Claude Cowork launches, champions help with first-time setup in their departments, answer questions, give hands-on help at office hours, and supply early success stories for launch communications.